**We build with Maven, and every snippet I find for Claude on Amazon Bedrock is Gradle. What goes in the POM?**

For Bedrock's `bedrock-runtime` endpoint, the Anthropic Java SDK needs two artifacts, both on major version 2:

```xml
<dependency>
    <groupId>com.anthropic</groupId>
    <artifactId>anthropic-java</artifactId>
    <version>[2.0.0,3.0.0)</version>
</dependency>
<dependency>
    <groupId>com.anthropic</groupId>
    <artifactId>anthropic-java-bedrock</artifactId>
    <version>[2.0.0,3.0.0)</version>
</dependency>
```

The range `[2.0.0,3.0.0)` is the Maven counterpart of `2.+` in the Gradle snippets. It holds you on the last major version before API version `2026-10-21`, which Claude models numbered 4.6 or lower don't support on Bedrock and which can cause a 400 error with them. To run Anthropic's example that lists available models, also add AWS's Bedrock client, `software.amazon.awssdk:bedrock`.